`user.interrupt` reaches one thread or many in Claude Managed Agents (beta), depending on `session_thread_id`. This Python call stops a single thread:

```python
client.beta.sessions.events.send(
    session.id,
    events=[{"type": "user.interrupt", "session_thread_id": thread.id}],
)
```

Leave the ID out and all non-archived threads are interrupted, the primary one too. Sessions with dynamic workflows add caveats. An interrupt ends no workflow run, and one that names a run's thread stops nothing. It closes the pending tool calls of other child threads, but don't count on it to close those of a run's thread.